**Color Palette Generator: A Claude Plugin by Pagespool**

Color Palette Generator is a plugin for Claude that appears in the plugin marketplace on claude.com. Its maker is Pagespool. A palette, in this sense, is a set of colors meant to be used together, and the plugin produces one of up to eight colors that fit with one another. The starting point can be a single color or an idea.

According to the marketplace listing, the result is more than a list of colors. Claude says what each color is for, and it shows the colors along with their hex codes, the short hexadecimal values that identify a color exactly. The listing names five settings in which the palette can be displayed: on a house, in a room, on a website, on a brand sheet or on a wedding invitation.

Two components are included in the plugin. One is called "Pagespool for pastel", and it connects to api.pagespool.com. The other is named color-palette-generator.

In the marketplace, each of these details sits beside a field called the developer tier, and for Color Palette Generator that tier is "Verified". The marketplace explains the label this way: "Verified plugins come from developers whose identity Anthropic has verified." The listing also carries an "Add to Claude" button.